`max` is the `effort` level to avoid when Claude Sonnet 4.6 or Claude Opus 4.6 runs the `computer_20251124` computer use tool, a version that requires a beta header. Anthropic's internal benchmarking suggests that it adds token cost on these two models without improving accuracy on UI tasks. The suggested default for both is `medium`, which offers the best accuracy-to-cost ratio.